**Q: Does `anthropic_beta_deployment` really want `agent = { agent = { ... } }`, with the word twice? It looks like a typo to me, but I'm guessing the nesting is intentional.**

It is intentional. The documented example for this resource in the Anthropic Terraform provider uses nested attributes throughout: `agent` wraps an inner `agent` object, each text block wraps an inner `text`, and `schedule` wraps `cron`.

```terraform
resource "anthropic_beta_deployment" "example_beta_deployment" {
  agent          = { agent = { id = "agent_011CZkYpogX7uDKUyvBTophP" } }
  environment_id = "env_011CZkZ9X2dpNyB7HsEFoRfW"
  initial_events = [
    {
      user_message = {
        content = [
          {
            text = { text = "Compile yesterday's orders into report.md." }
          },
        ]
      }
    },
  ]
  name = "Daily order report"
  schedule = {
    cron = {
      expression = "0 9 * * 1-5"
      timezone   = "America/Los_Angeles"
    }
  }
}
```

The agent ID, environment ID, name and prompt are sample values, so replace them with your own while keeping the nesting.